The team behind a restaurant supply ordering agent builds its tool list with a shared helper, which can attach the same common settings to every tool. Now they are adding the entry that lets the fast model consult a stronger one, and a developer is about to write a special case that strips those settings from it.

That special case isn't needed for the four generic properties. The advisor tool (type `advisor_20260301`, a Messages API beta with the header `advisor-tool-2026-03-01`) lets an executor model consult an advisor model, and its definition accepts the properties available on any tool definition: `cache_control`, `allowed_callers`, `defer_loading` and `strict`. They sit alongside the required `type`, `name` and `model` and the optional `max_uses`, `max_tokens` and `caching`.

Note that `cache_control` and `caching` are separate. The advisor-specific `caching` object is an on/off switch for caching the advisor's own transcript.